**Settings file entries: how to remove a Claude Code hook**

A hook entry in a Claude Code settings file is what defines that hook, a handler that runs automatically at a lifecycle event such as `PostToolUse`. To remove a hook defined this way, open the file that contains it and delete its entry. Claude Code has a file watcher that normally picks up direct edits to hooks in settings files automatically, and a deletion is one such edit.